**Channel only**, a value of the **How should Claude work in channels with guests** setting in Claude Tag, changes where a session runs when the Slack channel includes a guest. The session uses the standard environment rather than the environment set on the scope. As a result, the chosen environment's setup script, environment variables, and network access level don't apply while the guest is present. The value takes effect where the **New** Claude Tag version answers.